**Q: For browser `zoom` in Claude's beta Messages API, is `region` given as x, y, width, height?**

No. The `region` field of `BetaBrowserZoomInput` is written as [x0, y0, x1, y1], so the last two values are another x and y coordinate, not a width and a height. The array must hold exactly four numbers, since both its minimum and maximum length are 4. All four values are viewport pixels, in the same coordinate space as a full screenshot, which means positions read from a full screenshot can be used as they are.

```json
{ "region": [100, 200, 300, 260] }
```

The `zoom` tool then returns that area as a cropped, scaled-up screenshot.